**Is Claude Managed Agents only for agents, or can it handle a big repetitive job?**

*Q: I have a few thousand support tickets, and each one goes through the same multi-call routine on the Messages API. Is there another way to build this on Claude Platform?*

Yes. Claude Managed Agents, which is in beta, is an alternative to the Messages API for a large job that repeats the same step across many items, such as your tickets. The job does not have to be an agent for it to qualify.

Two kinds of work fall outside that case. One is a small job. The other is a job that needs no more than one call to the model per item. If each ticket took a single request, Managed Agents would not be the alternative to consider.